**Q: I'm new to scripting Claude Code. I want it to review my code, then dig into one area, then write a summary, all remembering the earlier steps. Do I have to cram everything into one giant prompt?**

No. Make the first request a normal `claude -p` call, where `-p` runs Claude Code non-interactively. Then add `--continue` to each later call so it joins the most recent conversation:

```bash
# First request
claude -p "Review this codebase for performance issues"

# Follow-ups in the same conversation
claude -p "Now focus on the database queries" --continue
claude -p "Generate a summary of all issues found" --continue
```

The first line carries no flag because it starts the conversation. Keep in mind that `--continue` targets the latest conversation, so if you run several conversations, capture the session ID and use `--resume` for the one you want.